**Our team is trying Claude Models on Google Cloud, the Anthropic managed one. We use a mix of older and newer models. Do I have to translate our Claude API model IDs into some other format?**

No format translation is needed. On Claude Models on Google Cloud (Anthropic managed), model IDs are shaped the same way as on the Claude API, and that holds for both naming schemes. Models of the 4.6 generation and later use the dateless form, and earlier models use the form that ends in a hyphen and a snapshot date:

```text
claude-{name}-{major}[-{minor}]
claude-{name}-{major}-{minor}-{YYYYMMDD}
```

`claude-sonnet-4-6` illustrates the first pattern and `claude-haiku-4-5-20251001` the second. Confirm which offering you're on, though: the Google managed one writes dated IDs with `@` before the date.